**`add_results` rebuilds the last message from results alone**

`add_results` rebuilds the last message of the conversation, and it expects that message to contain nothing but tool results. The design suits the sample Python async tool loop for the Claude Messages API, which sends only one message from the user, at the start:

```python
messages: list[MessageParam] = [{"role": "user", "content": "Run the tests of the api package and tell me what failed."}]
```

Accepting further user messages requires changing the function.